A workshop instructor named Tomás wants to show students how a reusable agent prompt can work on whatever text is supplied to it. He needs a demonstration where anyone can check the result at a glance.

The `slash-command-test` command suits this. It is a custom slash command in the chief_of_staff_agent example of Anthropic's claude-cookbooks repository, stored in `claude_agent_sdk/chief_of_staff_agent/.claude/commands/slash-command-test.md`. Below its frontmatter, the whole body is a single line of prompt:

```
Reverse the following sentence word wise: $ARGUMENTS
```

`$ARGUMENTS` is a placeholder, and a sentence takes its place. The prompt then tells Claude to reverse that sentence "word wise", meaning the order of the words is turned around. If Tomás uses the sentence "agents read files", the prompt is asking for "files read agents", which his students can verify by eye.